**How to prepare inputs for the merger-model skill**

Step 1 of the merger-model skill, in the investment-banking plugin of Anthropic's anthropics/financial-services repository, has Claude collect three groups of inputs before any calculation. LTM means last twelve months, NTM means next twelve months, and EPS is earnings per share.

**First, describe the acquirer.** Provide the company name, current share price and shares outstanding. Add LTM and NTM EPS on both a GAAP and an adjusted basis, the P/E (price-to-earnings) multiple, the pre-tax cost of debt, the tax rate, the cash on the balance sheet and existing debt.

**Next, describe the target.** Provide the company name, plus the current share price and shares outstanding if the target is public. Earnings can be given as LTM and NTM EPS or as net income, and valuation as either enterprise value or equity value.

**Finally, set out the deal terms.** These are:

- the offer price per share, or the premium to the current price;
- the consideration mix, meaning the % paid in cash versus the % paid in stock;
- any new debt raised to fund the cash portion;
- expected synergies, both revenue and cost, with their phase-in timeline;
- transaction fees and financing costs;
- the expected close date.

Give the phase-in timeline particular attention. The skill calls synergy phase-in critical, because Year 1 often delivers only 25-50% of run-rate synergies, the full annual level reached once the synergies are completely in place.